**Worked example: a study app that hands off from Apple's on-device model to Claude**

When Anthropic announced its Swift package for Apple's Foundation Models framework on June 8, 2026, it used a study app to show how an on-device model and Claude can share one session. Foundation Models is the Apple framework that lets Swift code use models natively.

**First turn.** A student asks what a term means. The app defines the term on-device.

**Second turn.** The student follows up: "why does this matter for everything else we've covered?" At this point the app hands off to Claude.

**What travels to Claude.** Apple's framework returns typed Swift values from `@Generable` annotations. The developer therefore reaches the Claude API call holding clean inputs, not raw user text.

**What comes back.** Anthropic's package handles streaming, tool calls and structured responses, and delivers them into the app's SwiftUI view.

**What the student sees.** Two models did the work, one for the definition and one for the follow-up. Anthropic describes the result as one experience for the user, with the right model behind each step.

Anthropic's second example follows the same sequence with different content. A journaling app can generate its daily prompts on-device, and then ask Claude to find threads that run across months of entries. In both cases the on-device model acts first and Claude takes the broader question.